**What is the Product Management plugin in the Claude marketplace?**

Product Management is a plugin listed in the Claude marketplace on claude.com. According to its listing, it covers the full product management workflow, which it breaks into six activities: writing feature specs, managing roadmaps, communicating with stakeholders, synthesizing user research, analyzing competitors, and tracking product metrics. Each activity has a matching slash command. Feature specs come from `/write-spec`, roadmaps are handled by `/roadmap-update`, stakeholder communication by `/stakeholder-update`, user research by `/synthesize-research`, competitor analysis by `/competitive-brief`, and metrics by `/metrics-review`. The listing page offers an "Add to Claude" button.